During code review at a bike-share company, someone proposes deleting the hard-coded region from two services that call Claude on Amazon Bedrock, one in Python and one in TypeScript. Both use Anthropic's `AnthropicBedrock` client, but the cleanup would affect them differently.

Without `aws_region`, the Python client looks at `AWS_REGION` / `AWS_DEFAULT_REGION` first. Next it tries the region configured for the boto3 session or AWS profile, including `~/.aws/config`. If nothing resolves, it raises `ValueError`.

Without `awsRegion`, the TypeScript client reads `AWS_REGION` and otherwise defaults to `us-east-1`. It never takes the region from `~/.aws/config`.

On a host with no region configured anywhere, the Python service would stop with an error while the TypeScript service would send requests to `us-east-1`. Setting `AWS_REGION`, which both clients read, keeps them aligned, and so does leaving the explicit arguments in place.